Not every delivery that follows a mid-turn consultation in Claude Managed Agents is plaintext: redacted delivery exists as well. These two forms, along with consultation threads, belong to one feature, the one through which a session asks for guidance before its turn is over. That feature is the advisor, and it is configured under `multiagent` with the entry `advisor: {type: "enabled", model}`.